# Worked example: getting one Mac onto a Linux build host with Claude Desktop

Dana, an administrator, is helping a macOS user open a Claude Desktop SSH remote session on `build01`, a Linux host behind a jump host. The organization uses an Amazon Bedrock named profile.

**First card.** The user reports "This computer's ssh refuses the jump host's user name". Under **View details**, the last line says `the name is the jump host's`. The user's `~/.ssh/config` has a domain account inside `ProxyJump`, so Dana moves that name to a `User` line in the jump host's own `Host` block. SSH now connects.

**Second card.** Next comes `Couldn't start Claude Code on build01`, with `No AWS config found` in the details. Claude Desktop sees no `config` file and no `credentials` file in the host's AWS folder. Dana considers the possibilities in turn: the named profile was never added, the files exist but the user's account can't read them, or a launcher should start Claude Code and the host names none. Here the profile is absent, so she adds it on the host and the user tries again.

**Cards she prepared for.** Claude Code on the host needs an inference credential that works there, so Dana also noted "SSH sessions can't use your model provider settings". For a refused credential kind, she would switch to one that works on a remote host or check the requirements for the Bedrock named profile. For an inference endpoint on the Mac itself, she would point the app at one that `build01` can reach.

Her notes carry one exception. With `claudeCodeProcessWrapperEnabled` on and no launcher named on a Linux or macOS host, a refused credential kind appears as `Your organization's launcher isn't set up on <host>`.